The spreadsheet behind a home renovation advice app's budget has one line for online lookups: number of searches times the search fee. The real invoice from the Claude API comes in higher, and the developer wants to know what the line missed.

It missed tokens. With Claude's web search tool, the fee of $10 USD per 1,000 searches is charged in addition to token usage, and the content that searches generate is billed at standard token costs. Search results count as input tokens in two places: within a turn, while Claude keeps searching, and in later turns of the same conversation.

A homeowner who triggers a search about deck stain and then asks five follow-up questions therefore has those results counted as input on the later turns too. The budget needs two lines, one for searches and one for the tokens that the results add.